**Adding a version to a skill from Go**

A Go program that needs to add another version to a skill has to reach the endpoint POST /v1/skills/{skill_id}/versions. It identifies the skill by its ID string and describes the request with `anthropic.SkillVersionNewParams`, and it gets back a pointer to an `anthropic.SkillVersion` along with an error value. The Anthropic Go SDK (anthropic-sdk-go) exposes this operation on the `Versions` group nested under `Skills`, as `client.Skills.Versions.New`.

```go
// Signature
client.Skills.Versions.New(ctx context.Context, skillID string, params anthropic.SkillVersionNewParams) (*anthropic.SkillVersion, error)
```